**Q: So I've got a single question and answer working with Claude in Go, and now I'd like a back-and-forth chat. How do I carry the earlier turns into my follow-up?**

Keep the history in a `[]anthropic.MessageParam` slice and send the whole slice each time. With the Anthropic Go SDK, `message.ToParam()` converts Claude's reply into the form the slice holds. After a first `client.Messages.New` call made with `messages` returns `message`, append the reply, append the next user turn, and call again:

```go
messages = append(messages, message.ToParam())
messages = append(messages, anthropic.NewUserMessage(
	anthropic.NewTextBlock("My full name is John Doe"),
))

message, err = client.Messages.New(context.TODO(), anthropic.MessageNewParams{
	Model:     anthropic.ModelClaudeOpus5_6,
	Messages:  messages,
	MaxTokens: 1024,
})
```

Repeat those steps for each further turn.